# Questions and answers: bids that cannot be compared or used yet

These answers describe the supplier-bid contract in Anthropic's claude-for-manufacturing plugin, which governs how the `supplier-quote-request` skill compares bids and how the `quote-build` skill uses them.

**Two suppliers quoted in different currencies. Does the comparison convert one of them?**
It does not. Each bid keeps the currency it was stated in, and the two are not ranked against each other. A null `currency` leads to the same result: nothing is converted, and the bid with the unstated currency is not ranked against the others.

**One supplier folded tooling into its piece price. Is that bid hidden?**
It is shown. When `tooling_in_unit_price` is true, the comparison flags the bid because its piece price is not comparable to one from a bid with tooling separate.

**What happens to a bid that ignored the mandated response format?**
Such a bid carries `conformance: off_format`. The comparison lists it with `fields_missing`, the list of values the supplier did not supply, and the skill drafts the restatement request. A restated bid gets a new `bid_ref` with the final number incremented, and its `supersedes` field can name the bid it replaces.

**The buyer decided to rebid. What does the customer quote use meanwhile?**
The buyer's decision is kept in a selection record. When its `decision` is `rebid`, or when it is `no_award`, `quote-build` produces no sourced line. The outside-processing line stays as it would have been without the sourcing event, and it says that the event is open.